**Q: The Anthropic SDK for TypeScript is installed with `npm install @anthropic-ai/sdk`, so npm is also the official tool for working on the repo itself, isn't it?**

No. That npm command is how the README tells you to add the SDK to an application, but development on the anthropics/anthropic-sdk-typescript repository uses the `pnpm` package manager (pnpm.io). The repository's CONTRIBUTING.md says that other package managers "may work but are not officially supported for development." You might get by with a different one, but `pnpm` is the supported choice, and the guide's setup, test and lint commands are written for it, including `pnpm install`, `pnpm build`, `pnpm run test` and `pnpm lint`.